# Pairing session: "I hid the thinking, so why does Claude still pause?"

**Junior engineer:** Our kitchen assistant calls the Claude API with thinking on. I set the `display` field in the thinking configuration so that nothing readable streams during thinking. I expected the pause before the answer to vanish.

**Senior engineer:** That setting doesn't skip any thinking. The model still thinks in full. What you can gain is an earlier start for the final text that comes after it.

**Junior:** We already stream, though. Shouldn't that hide the delay?

**Senior:** Streaming sends output as it is produced, so the cook can start reading at the first visible words and doesn't have to wait for the final ones. It only helps once there is something to show. When the model thinks first, a streamed response can open with seconds of emptiness, and `display` is the field that determines what goes out in that period. You chose nothing readable, so the screen stays empty until the answer begins.

**Junior:** Can we keep the setting and still show some activity?

**Senior:** Yes, from our own code. When Claude calls the recipe lookup tool, the screen can show a status line that names that tool. In hands-free voice mode, the app can speak a short holding phrase such as "Let me check that" as the tool call starts.

**Junior:** Which `display` values can I pick from?

**Senior:** That varies by model, and so does the default. Look up our model in the thinking documentation before changing it again.